The `scribe` skill in the Zoom plugin for Claude gives a rule for reading mismatched status codes in Zoom AI Services Scribe fast mode, the synchronous call that transcribes one file. When the frontend shows `504` and the backend shows `200`, the skill says to treat it "as a browser/edge timeout race, not an automatic transcription failure."